A launch ticket that talks about changing "terms", a "policy" or an "agreement" is one kind of item marked for privacy attention. So is a ticket with data-collection wording ("new data", "collect", "tracking"), health wording ("health", "medical", "HIPAA") or personal-information wording ("personal data", "PII", "user data"). These terms sit among the privacy triggers of launch-watcher, the agent in Anthropic's claude-for-legal Product Counsel Plugin that surfaces upcoming launches likely to need legal review.